**Q: What's the URL for editing a stored vault credential when I reach Claude through Google Cloud, the Anthropic managed kind?**

On Google Cloud (Anthropic managed), send the beta Update a Credential POST to:

```
https://claude.googleapis.com/v1/projects/$ANTHROPIC_GOOGLE_CLOUD_PROJECT/locations/global/workspaces/$ANTHROPIC_GOOGLE_CLOUD_WORKSPACE_ID/invoke/v1/vaults/$VAULT_ID/credentials/$CREDENTIAL_ID
```

It helps to read the URL as two halves split at `/invoke`. The first half, on the host `claude.googleapis.com`, gives your project, the location `global` and your workspace ID, in that order. The second half is the usual Claude API path, `/v1/vaults/{vault_id}/credentials/{credential_id}`, which identifies the vault and the credential inside it. That's why `/v1` shows up twice: once before `projects` and once after `/invoke`.

The example request to this address includes the header `anthropic-beta: managed-agents-2026-04-01` and authenticates with a Google access token.